A clean terminal is required to finish adding a private certificate authority to self-hosted Claude Managed Agents on Docker Compose. It must hold no proxy variables and none beginning with `ANTHROPIC_`, `CMA_`, or `SSL_CERT_`. Recall how the stack was started as well, because its `-f` options or `COMPOSE_FILE` value have to be reused. With `ca.pem` mounted and `.env` updated, recreate the server:

```bash
docker compose up -d --force-recreate cma-server
```